**Paging through PagerDuty's per-incident analytics rows**

Fetching more than one page of PagerDuty's per-incident analytics rows relies on a cursor. Take the `last` value from each response and send it as `starting_after` in the following request's body. Each row describes one incident together with derived metrics. Anthropic's claude-tag-plugins repository warns, in its pagerduty-api skill, that only some plan tiers offer analytics. The endpoint that works this way is:

```
POST /analytics/raw/incidents
```